**Whose signature does the Claude API trust when the caller runs on AWS?**

*I assumed my workload would forward its AWS access keys to Anthropic somehow. Is that what federation means here?*

No. With Workload Identity Federation (WIF), what an AWS workload exchanges for Claude API access is an OIDC identity token signed by AWS. There are two ways to obtain one. The recommended way is to call the AWS STS `GetWebIdentityToken` API, which works wherever the workload has AWS credentials: Lambda, EC2, ECS, and EKS. Your AWS credentials are used to make that STS call, and the resulting token is the thing you exchange. The second way, the Kubernetes projected-token path, is an alternative for EKS workloads and works only inside a pod.